With two terminal windows open, Arjun sees `Not logged in · Please run /login` in a Claude Code session that he has been working in for an hour. He signs in with his claude.ai account in the other Claude Code window, then hesitates: must he quit and relaunch the first one?

He doesn't need to. An interactive Claude Code session showing this message starts using a claude.ai login on its own when the sign-in happens in another Claude Code window that uses the same configuration directory. One exception depends on platform and version. Before v2.1.286 on macOS, the session could keep showing the message after a sign-in from another window. If Arjun runs one of those versions on a Mac, he restarts the session that shows the message.